Two Unreal wrappers for the Zoom Meeting SDK, one for C++ and one for Blueprint, do not have the same methods available. A developer therefore cannot assume that a method present in one of them is also present in the other. The Zoom plugin, a Claude plugin for planning, building and debugging Zoom integrations, flags this difference as a wrapper-specific risk in its Unreal lifecycle workflow document.